**`BetaManagedAgentsSessionMultiagentSubagentsEnabled`**

`BetaManagedAgentsSessionMultiagentSubagentsEnabled` is the object in the Claude Managed Agents beta Sessions API which states that the agent can spawn session threads. Besides `type: "enabled"`, it has two fields. `inline_agents` says whether the agent can define inline agents, which are not saved, when it spawns session threads. `predefined_agents` holds the full `agent` definitions of saved agents that this agent can spawn as session threads.

```
type: "enabled"
inline_agents: BetaManagedAgentsMultiagentInlineAgents
predefined_agents: array of BetaManagedAgentsSessionThreadAgent
```